# Fill in the blanks: headers for the Claude Messages API

Complete this cURL request to Claude's Messages API, once for each scenario. The answers follow.

```bash
curl ____A____ \
  -H "content-type: ____B____" \
  -H ____C____ \
  -H "anthropic-version: ____D____" \
  -d '{
    "model": "claude-opus-5-6",
    "max_tokens": 1000,
    "messages": [{"role": "user", "content": "List three uses for baking soda."}]
  }'
```

**Scenario 1.** You hold an API key.
**Scenario 2.** You have no key, but you signed in through `ant`, the Claude API's command-line tool, with `ant auth login`.

## Answers

Blanks A, B and D are identical in both scenarios. The request is a `POST` to A, `https://api.anthropic.com/v1/messages`. B is `application/json`, and D is `2026-10-21`.

Blank C is the authentication header, and it changes with the credential.

For scenario 1, C is `"x-api-key: $ANTHROPIC_API_KEY"`. The shell needs the variable defined first:

```bash
export ANTHROPIC_API_KEY="sk-ant-..."
```

That `export` lasts for the current shell session only. A second terminal window does not get the value from this command, and setting it for every new shell, or on Windows, is a separate setup step.

For scenario 2, C is `"Authorization: Bearer $(ant auth print-credentials --access-token)"`. The inner command outputs the access token belonging to your CLI sign-in, and the `$(...)` substitution places it after the word `Bearer`. cURL then authenticates with a bearer token, and no API key is involved.